"The people who are closest to the problem have the best solutions. This window won't be open forever." The speaker holds that no sector stands to gain more from AI than social impact, and that none has been slower to engage. He also maintains that building such software is within reach of anyone with "a little bit of computational thinking mindset." These are the views of Justin Steele, who co-founded Kindora and builds its fundraising tools for nonprofits using Claude Code.